A theatre's lighting assistant calls a home-made `set_cue` function and also edits cue files with shell commands. Under the Claude Agent SDK, `PreToolUse` and `PostToolUse` hooks blocked changes during performances and logged the rest. The developer needs the same control on Claude Managed Agents (beta).

The answer depends on the kind of tool. For a custom tool like `set_cue`, the client already sees every `agent.custom_tool_use` event before it responds, so the checking and logging go in that handler, around the `user.custom_tool_result` reply.

Built-in tools run inside the session sandbox automatically. Setting `permission_policy: always_ask` on them lets the client review every call, and it answers paused calls with `user.tool_confirmation` events.

The `auto` policy doesn't give that coverage. It has the server evaluate each call, and a call evaluated as safe runs without reaching the client, so the performance-time check would never see it.